To stop engineers from overwriting each other's edits to an internal coding helper, a robotics startup keeps a shared chat thread where people announce "I'm editing now." People forget to post.

Claude Managed Agents (beta) can enforce this check itself. Agents are versioned, and an update may include the `version` that the caller last read. The change goes through only if the agent is still at that version, and supplying it is the recommended default for interactive callers. In Python:

```python
updated_agent = client.beta.agents.update(
    agent.id,
    version=agent.version,
    system="You are a helpful coding agent. Always write tests.",
)

print(f"New version: {updated_agent.version}")
```

A supplied `version` must be at least 1. When it differs from the current version, the request returns a 409, even if the fields sent already equal what's stored. The engineer then rereads the agent and retries the update.